An engineering manager who heard about an agent that turns a ticket into working code wants to understand what happens between the ticket and the commit. The CLAUDE.md of Anthropic's riv2025-long-horizon-coding-agent-demo repository, now archived, described this chain and reported it as fully operational as of 2026-02-26.

A GitHub issue carrying a rocket reaction triggered the agent through the issue-poller and then the agent-builder workflow. The AgentCore container (the demo runs on AWS Bedrock AgentCore) started, cloned the repository and ran the Claude SDK against Bedrock. The agent generated code, committed it to the `agent-runtime` branch, and pushed it by means of a post-commit hook. To read what the agent wrote, the manager would look at that branch. The status is a dated report from the project itself, and the repository no longer receives updates or fixes.